`--storage-configuration` is the argument of `aws bedrock put-project-data-retention-storage` that tells Amazon Bedrock which S3 bucket and KMS key an end customer's project uses under Enterprise Frontier Safeguards (EFS). It takes three values: `kmsKeyArn` for the key's ARN, `s3BucketArn` for the bucket's ARN, and `s3BucketOwner` for the ID of the account that owns the bucket. A platform, meaning a company that serves Claude to its own customers, runs the command for each project and does not save the storage on its AWS account.

```bash
aws bedrock put-project-data-retention-storage \
  --project-identifier "$PROJECT_ID" \
  --model-provider anthropic \
  --storage-destination customer_managed \
  --storage-configuration "kmsKeyArn=arn:aws:kms:us-east-1:111122223333:key/1234abcd-12ab-34cd-56ef-1234567890ab,s3BucketArn=arn:aws:s3:::amzn-s3-demo-bucket,s3BucketOwner=111122223333" \
  --region us-east-1
```